**Q: I updated Claude Code, and I've been logged in with my claude.ai account for ages. Shouldn't my claude.ai plugins already be syncing to the terminal?**

An older login may be the holdup. A claude.ai sign-in made on an earlier version of Claude Code doesn't cover plugins until Claude Code renews it in the background. You can wait for that renewal, or get access sooner by signing in again from a session:

```
/login
```

Plugin sync doesn't begin in that same session. It starts the next time you start Claude Code, so exit and relaunch after logging in. Syncing plugins in terminal sessions requires Claude Code v2.1.273 or later.